**The index in my "bound to a different conversation" error doesn't line up with my `messages` array. Which thinking blocks do I delete?**

Check whether your Claude API history contains `role: "system"` messages or two consecutive messages with the same role. The prefix check error counts such a message as part of the one before it, so the position it reports, like `messages.1.content.0`, can be lower than the index in your own array.

When either pattern is present and you're fixing the error by hand, don't work from that position. Remove all `thinking` and `redacted_thinking` blocks, keep everything else, and resend.

The `path` in an `input_transformations` entry, the array that lists blocks the API dropped, numbers things differently. It counts each message separately.